**What Rust code can do with organization API keys**

An organization's API keys can be listed, read one at a time, and updated from the Anthropic Rust SDK, but the accessor for them offers no way to create or delete a key. Listing uses `GET /v1/organizations/api_keys` and yields `Page<ApiKey>`. On `/v1/organizations/api_keys/{api_key_id}`, a `GET` reads and a `POST` updates, each yielding `ApiKey`. The matching methods are `list(ApiKeyListParams)`, `retrieve(ApiKeyRetrieveParams)` and `update(ApiKeyUpdateParams)` on `client.organization().api_keys()`.

```rust
// params: ApiKeyUpdateParams
client.organization().api_keys().update(params).await // ApiKey
```